**Q: I want tiered handouts, but I'd rather the kids not see "below grade level" printed on theirs. My understanding is that `k12-lesson-plan-creation` keeps that wording off the student pages. Is that so?**

Yes. When a teacher asks for leveled or tiered student materials, the `k12-lesson-plan-creation` skill from Anthropic's repository anthropics/k12-teacher-skills labels them Group A / B / C. Group A is below grade level, Group B is at grade level, and Group C is above grade level. The skill's output contract, its set of hard requirements for document content, says the wording about levels stays in the teacher-facing documents, which are the lesson plan and the observation template. This labeling applies only if the teacher asked for leveled or tiered materials.